A site reliability engineer shows check results in a Claude Code panel, and every line looks alike. She has been typing failures in capital letters to make them noticeable.

The `Text` element of a Claude Code mod handles this with styles. It draws the string passed in `children`, using the styles given as props. Six props are switched on with `true`: `bold`, `italic`, `underline`, `strikethrough`, `dimColor` and `inverse`. Two take a color: `color` and `backgroundColor`. In JavaScript:

```javascript
Text({ color: 'red', children: ['Disk check failed'] })
Text({ bold: true, children: ['Summary'] })
Text({ strikethrough: true, children: ['Old alert'] })
Text({ backgroundColor: 'blue', children: ['On call'] })
```

She gets `Text` from `$.ui.resolve(e)` in her mod's `ui.render` handler. A `Text` with only `children` draws plain text. `backgroundColor` fills only as wide as the text itself.